A marketing manager at a furniture retailer cares mostly about his company's own numbers: search results, site visits and advertising. He wants to see whether a plugin he is considering for Claude has named tools for each, plus something named for linked accounts and sites.

The tool list of the OpenRush plugin in the Claude marketplace includes five names that fit:

```
get_search_performance
get_website_analytics
get_ad_performance
list_connections
list_websites
```

The three `get_` tools are named for search performance, website analytics and ad performance. The two `list_` tools shown here are named for connections and websites. According to the OpenRush listing, Claude connected to the plugin can read a user's Google Search Console, Google Analytics and Google Ads for real clicks, sources, positions, spend and conversions. These five tools are part of the 24 that OpenRush lists.